**Q: My understanding is that on a slow week the Monday growth brief just says nothing much happened, and it never lists more than three things to do. Have I got that right?**

Yes on both counts. The marketing-monday skill in Anthropic's Small Business plugin tells Claude not to pad a quiet week. Its stated reason is that writing "Nothing material changed" protects the credibility of the week when something did change. The cap on recommendations is also explicit: the brief must not exceed three actions, because, in the skill's words, "Four is a to-do list nobody works." If the honest answer is that nothing needs to change, Claude is told to say that instead of manufacturing actions.